**Questions about three recommended patches for the Zoom Video SDK Windows samples**

The Zoom plugin's Windows UI integration guide, found in Anthropic's knowledge-work-plugins repository, supplies code fixes for its sample projects. Three of them are explained here.

*Where does audio start once `audioOption.connect` is `false`?*
It starts in `CustomZoomDelegate::onSessionJoin()`, the callback for a joined session, where the guide considers connecting audio safe. Inside an `if (m_pManager)` check, two lines do the work:

```cpp
IZoomVideoSDKAudioHelper* audioHelper = m_pManager->GetSDK()->getAudioHelper();
audioHelper->startAudio();
```

*How does the C++/CLI wrapper stop leaking `RemoteVideoHandler` objects?*
The wrapper, which connects C# code to the native SDK, gains a member map named `m_remoteHandlers`, keyed by user ID. `SubscribeToUserVideo` saves every new handler there. When `UnsubscribeFromUserVideo` finds an entry for the user, it finishes in this order:

```cpp
RemoteVideoHandler* handler = m_remoteHandlers[userId];
videoPipe->unSubscribe(handler);  // Pass actual handler
delete handler;
m_remoteHandlers.Remove(userId);
```

*What does the `IDisposable` patch add to the C# class `ZoomSDKInterop`?*
It adds four members: a `_disposed` flag, a finalizer `~ZoomSDKInterop()` that calls `Dispose(false)`, a public `Dispose()` that calls `Dispose(true)` followed by `GC.SuppressFinalize(this)`, and a protected virtual method:

```csharp
protected virtual void Dispose(bool disposing)
{
    if (!_disposed)
    {
        if (disposing)
        {
            Cleanup();
        }
        _disposed = true;
    }
}
```

*Does the finalizer run `Cleanup()`?*
No. It passes `false`, and `Cleanup()` requires `disposing` to be true on an object that has not yet been disposed.